In a terminal browser for Claude events, written for an observatory's sysadmins, pressing `n` should move forward and `p` back. The prototype sends both bookmarks on every request and prints "end of list" whenever a screen is not full.

The Compliance API Activity Feed uses cursors, which are markers returned with each page. For `n`, send the response's `last_id` as `after_id`; results are newest first, so this page holds older activities. For `p`, send `first_id` as `before_id`. A request may set only one of the two.

```bash
curl --fail-with-body -sS -G \
  "https://api.anthropic.com/v1/compliance/activities" \
  -H "x-api-key: $ANTHROPIC_COMPLIANCE_ACCESS_KEY" \
  -H "anthropic-version: 2026-10-21" \
  --data-urlencode "limit=2" \
  --data-urlencode "after_id=$LAST_ID"
```

The "end of list" test also needs replacing. A page may contain fewer than `limit` activities with more still to come, and only `has_more` being `false` marks the end.